Saving $1 per million input tokens and $5 per million output tokens relative to Claude Opus 4.6 ($5 / $25) does not require a smaller context window or a shorter output limit. One Opus model keeps the 1M context and 128K max output at $4 / $20, and it moves the knowledge cutoff from May 2025 to October 2026. It also keeps adaptive thinking always on and lowers the default effort from `high` to `medium`. That model is Claude Opus 5.6.